**Q: After running my function, can I send the Claude API just the result, or trim Claude's previous reply to keep the request small?**

Neither. The follow-up Messages API request adds two messages to `messages`, and the first must be unmodified. The full sequence for a client tool call is:

1. Extract `name`, `id` and `input` from the `tool_use` block, which is Claude's request for the call.
2. Run the matching tool in your own code.
3. Send a new request with an `assistant` message holding the response's `content` unchanged, then a `user` message with one `tool_result` for each `tool_use` block.

In Python, where `tool_results` is your list of `tool_result` blocks:

```python
messages += [
    {"role": "assistant", "content": response.content},
    {"role": "user", "content": tool_results},
]
```

Passing `content` back whole also preserves any `thinking` blocks.